**Q: Someone mentioned "FAS" in a meeting about AI agents and I just nodded along. What is it, and does it replace Claude in Bedrock?**

FAS stands for Financial Analysis Solution, an Anthropic offering. It is a production-ready foundation for building AI agents geared specifically toward financial services use cases. Anthropic's financial services guide to building autonomous AI agents presents it as something that financial institutions can use in addition to Claude in Amazon Bedrock, so it is described as a complement and not a replacement. FAS accelerates agent development through pre-built integrations with over 10 financial data providers.